**Several clusters, one certificate authority**

An engineer who wants multiple Kubernetes clusters to rely on the same CA for a Claude Enterprise MCP tunnel can't use the **Setup token** option. The remaining choices are **Your own CA** and **Your own server certificate**, known together as your own certificates. Under both, the engineer can tell the Owner that no setup token is wanted, and the Owner passes over the **Create setup token** step in claude.ai.